**Q: Did Graph really make SRE teams five times faster at fixing incidents?**

Not quite. The figure in Anthropic's LaunchNotes case study concerns identifying incidents, not resolving them. Teams using Graph, LaunchNotes' developer productivity product built on Claude in Amazon Bedrock, achieved 5x faster incident identification for site reliability engineering (SRE) teams. The case study's headline gives the number as "5x faster," while its later list of results says Graph reduces incident identification time by "up to 5x," so the careful reading is up to five times faster. The claim covers how quickly SRE teams spot an incident.